A chess coaching app streams Claude's advice after each move and throws away the reasoning text that arrives with it. The developer wants replies to stream faster. Her co-founder hopes that leaving the reasoning out will also shrink the invoice.

Only the first wish is met by the `display` field, which launched for extended thinking (the Claude API feature that returns reasoning in thinking blocks) on March 16, 2026. Setting `thinking.display: "omitted"` left thinking content out of responses for faster streaming. Billing was unchanged, so the setting saved no money.

The thinking blocks did not vanish from the response. They still arrived, each with an empty `thinking` field and with the `signature` preserved for multi-turn continuity. That matters for a coaching session that runs across a whole game, where the conversation continues over many turns.